# Support replies: "Why can't this customer use their own token?"

A platform team uses these replies when product engineers report trouble with per-customer OAuth access tokens in Linked billing, part of the Claude Platform OAuth beta. Such a token can bill only the customer it belongs to.

**"There is no token in the store for this customer."**
Look at what they approved. A customer who approved only the deprecated scope has no access token of their own, so there is nothing to hand to a sandbox or a single-tenant deployment.

**"The refresh returned `invalid_grant`. Can I send a new link?"**
Not yet. The response says only that the refresh token can't be used now, without a reason. Stop refreshing the customer and rule out two things. First, did all customers get `invalid_grant` at the same moment? Then the cause is probably ours, for example an archived workspace. Second, is their organization suspended? Anthropic support, or our Anthropic account team, can tell us.

**"They are suspended."**
Keep the refresh token and leave the customer linked. The token works again after the suspension ends.

**"Neither applies."**
The token expired or was already used, the connection ended, or its workspace was archived. Link the customer again.

**"It says `unauthorized_client`."**
Nothing was revoked. Send us the `error_description`, which usually identifies something fixable: no default workspace, or `offline_access` gone from the app. After the fix, the same token can be sent again. The exception is a changed or archived operator service account, after which each refresh of a working token gets `unauthorized_client` and repeating it achieves nothing.